Two developers at a tutoring startup disagree about letting an automated process rewrite what their agent remembers. One wants it to run unattended, and the other wants to read every edit first. Dreaming in Claude Managed Agents supports either position. Dreaming, which Anthropic announced as a research preview on May 6, 2026, reviews an agent's past sessions together with its memory store and produces a reorganized version of that memory, merging duplicate entries and replacing stale ones. The developer chooses how much control to keep. The first option is to let dreaming update memory on its own. The second is to review the changes before they are applied, which is what the more cautious of the two developers asked for.